To confirm that an agent's model can be given memory that outlasts a Claude Managed Agents session, look for its ID here. Haiku has two entries, `claude-haiku-5-5` and `claude-haiku-4-5-20251001`. Fable has three: `claude-fable-5`, `claude-fable-5-1` and `claude-fable-5-2`. Sonnet has four (`claude-sonnet-4-6`, `claude-sonnet-5`, `claude-sonnet-5-5`, `claude-sonnet-5-6`), as does Mythos (`claude-mythos-preview`, `claude-mythos-5`, `claude-mythos-5-1`, `claude-mythos-5-2`). Opus has seven: `claude-opus-4-5-20251101`, `claude-opus-4-6`, `claude-opus-4-7`, `claude-opus-4-8`, `claude-opus-5`, `claude-opus-5-5` and `claude-opus-5-6`. All of these models support memory stores, which are in beta.